**`agents.archive` and `environments.archive` in Managed Agents**

`client.beta.agents.archive` and `client.beta.environments.archive` are the Anthropic Python SDK calls for cleaning up Managed Agents resources. The first takes the agent's ID and archives the agent. The second takes the ID of the environment, which is the container template the agent runs in, and archives that. They are separate calls, one per resource.

```python
client.beta.agents.archive(AGENT_ID)
client.beta.environments.archive(ENV_ID)
```